# How to pick scopes for managing Zoom Phone auto receptionists

These steps use `granular-scopes.md`, the table of Zoom API endpoints and OAuth scopes in the Zoom plugin of anthropics/knowledge-work-plugins. In Zoom Phone, an auto receptionist is a resource that can have phone numbers assigned to it and has its own policy. Every auto receptionist scope below is listed only with an `:admin` or `:master` suffix, so append one of them.

1. **Cover the receptionist itself.** Adding one takes `phone:write:auto_receptionist`, fetching one takes `phone:read:auto_receptionist`, and listing them takes `phone:read:list_auto_receptionists`. Changes use `phone:update:auto_receptionist`. The delete endpoint is for a non-primary auto receptionist and uses `phone:delete:auto_receptionist`.

2. **Add the number scopes if the app moves phone numbers.** Numbers have their own resource, `auto_receptionist_number`. Assignment needs `phone:write:auto_receptionist_number`. A single scope, `phone:delete:auto_receptionist_number`, serves both "Unassign a phone number" and "Unassign all phone numbers".

3. **Add the policy scopes if the app edits policy.** Read a policy with `phone:read:auto_receptionist_policy`. Add a policy subsetting with `phone:write:auto_receptionist_policy` and remove one with `phone:delete:auto_receptionist_policy`. Updating the policy and updating a subsetting both fall under `phone:update:auto_receptionist_policy`.

4. **Treat audio separately if the app also adds audio items.** The Audio Library group splits its writes in two. "Add audio items" maps to `phone:write:batch_audios`, and "Add an audio item for text-to-speech conversion" maps to `phone:write:audio`. Both are listed without a suffix as well as with `:admin` or `:master`.

An app that only adds receptionists and assigns numbers, using the `:admin` forms, would request:

```
phone:write:auto_receptionist:admin
phone:write:auto_receptionist_number:admin
```